**Q: We bill customers on a recurring basis through Pine Labs. What can I see about that from inside Claude, and can I narrow the results down?**

Pine Labs Payments Assistant, a plugin in the Claude marketplace, covers recurring payments by letting you review three kinds of record from your Pine Labs merchant account: subscription plans, subscriptions and subscription presentations. You can narrow what comes back with four filters, which are status, frequency, amount and date. A request might combine them, such as asking for subscriptions of a certain frequency within a date range. The subscription tools are read-only, so Claude retrieves and explains these records but does not modify your account.